**Archive in the Claude Desktop Code tab**

**Archive** moves a Claude Desktop Code tab session to your archived sessions. Hover over the session in the sidebar, open its menu, and select **Archive**. If the session has a worktree, its own isolated copy of the Git repository, archiving can lose work in it, so save what you want to keep beforehand. Files that Git ignores, such as `.env`, don't count as changes; copy them outside the worktree first, because Desktop can delete it.